Reviewing a pull request can involve four distinct checks: security vulnerabilities, test coverage, code style and architectural consistency. In Anthropic's example of automated code review, a lead agent sends each check to a specialized subagent, collects the results and synthesizes a unified review. A lead agent in this kind of hierarchy may also do some subtasks itself. For tasks that decompose clearly into subtasks with minimal interdependence, Anthropic recommends this design, the orchestrator-subagent pattern.